`client.messages.batches.create` in the Python SDK submits a batch to Claude's Message Batches API, and it supports prompt caching through each request's `system` list. Every `Request` gets the same text blocks, with the large shared one marked by `cache_control`. Only `custom_id` and the user message differ.

```python
import anthropic
from anthropic.types.message_create_params import MessageCreateParamsNonStreaming
from anthropic.types.messages.batch_create_params import Request

client = anthropic.Anthropic()

system = [
    {"type": "text", "text": "You are an AI assistant tasked with analyzing literary works.\n"},
    {
        "type": "text",
        "text": "<the entire contents of Pride and Prejudice>",
        "cache_control": {"type": "ephemeral"},
    },
]

message_batch = client.messages.batches.create(
    requests=[
        Request(
            custom_id="my-first-request",
            params=MessageCreateParamsNonStreaming(
                model="claude-opus-5-6",
                max_tokens=1024,
                system=system,
                messages=[{"role": "user", "content": "Analyze the major themes in Pride and Prejudice."}],
            ),
        ),
        Request(
            custom_id="my-second-request",
            params=MessageCreateParamsNonStreaming(
                model="claude-opus-5-6",
                max_tokens=1024,
                system=system,
                messages=[{"role": "user", "content": "Write a summary of Pride and Prejudice."}],
            ),
        ),
    ]
)
```